`tool_choice` is the request setting that governs how a Claude model selects tools, and on Claude Sonnet 5.5 two of its types do not work. According to Anthropic's changelog, a request that uses either of these types returns a 400 error, the HTTP status for a rejected request:

```
any
tool
```

Code that sets `tool_choice` to one of these types gets that error when the model is `claude-sonnet-5-5`.